**I forked my session with `--fork-session` and it knows nothing about the MCP task I had running. Bug?**

That's expected in Claude Code. An existing MCP task (a long job run by the MCP server) isn't followed by a session started with `--fork-session`, by a brand-new session, or by a resume done in a one-shot run such as `claude -p "<prompt>"`. To pick the task back up, go to the session that actually has it. You can attach to that session, resume it interactively, or resume it with `--input-format stream-json`.